When proposals are turned on and an agent's requested rule fits its signed ceiling, there are three ways to handle it. An experimental option, `claude`, hands it to a reviewer agent that can approve, escalate, or reject with guidance. The demo uses `auto-within-ceiling`, approving when OpenShell's risk check also finds nothing. With `manual`, the outcome is logged as "recommend approve" and a person runs `openshell rule approve`. In the openshell-policy quickstart of anthropics/claude-quickstarts, the choice is the `review.mode` setting in `agentpolicy.yaml`.